**Reading the response after archiving an MCP tunnel**

After a successful `POST /v1/tunnels/{tunnel_id}/archive`, the Claude API sends back the MCP tunnel itself. A sample body with status 200 looks like this:

```json
{
  "id": "id",
  "archived_at": "2019-12-27T18:11:19.117Z",
  "created_at": "2019-12-27T18:11:19.117Z",
  "display_name": "display_name",
  "domain": "domain",
  "type": "tunnel"
}
```

Two of the six fields, `archived_at` and `created_at`, are timestamps, and `type` reads `"tunnel"`. This return value of Archive Tunnel is a `BetaTunnel` object. The research-preview Tunnels API needs `anthropic-beta: mcp-tunnels-2026-06-22` and can change with no deprecation period.